**Status 409 or 403 on a Claude Tag Bundle Plugin update**

When a request to `POST /v1/organizations/claude_tag/bundles/{bundle_id}/plugins` ends in a 409, the method's own code for that status is `slack_channel_set_up_settings_conflict`. A 403 has more possibilities: `remote_sessions_not_enabled`, `organization_level_scoped_api_key_required`, `compliance_configuration_restricted`, `claude_tag_writes_not_enabled` or `api_key_scope_missing`. A client reads the code from `error.details.error_code`. All six belong to Update Bundle Plugins, a beta Claude Tag method of the Claude API, which may also return the API's general HTTP errors.